**Q: A teammate lost one of our Claude API keys. I have its ID, so I figured I could call the retrieve endpoint and read the secret back. That works, right?**

No. The Retrieve API Key endpoint never returns the key's secret value. The request looks like this:

```
GET /v1/organizations/api_keys/{api_key_id}
```

It looks up a single API key in your organization by its ID and returns information about that key, with the secret always left out. The endpoint belongs to the Admin API, so calling it requires an Admin API key, and it is intended for programmatic key management. Anyone who wants to view or create their own API keys should use the API keys page in the Claude Console.